A developer choosing a Claude model that can use packaged, on-demand expertise has options in five model families. Haiku offers `claude-haiku-4-5-20251001` and `claude-haiku-5-5`. Sonnet offers `claude-sonnet-4-6`, `claude-sonnet-5`, `claude-sonnet-5-5` and `claude-sonnet-5-6`. From Opus there are `claude-opus-4-5-20251101`, `claude-opus-4-6`, `claude-opus-4-7`, `claude-opus-4-8`, `claude-opus-5`, `claude-opus-5-5` and `claude-opus-5-6`. Mythos contributes `claude-mythos-preview`, `claude-mythos-5`, `claude-mythos-5-1` and `claude-mythos-5-2`, while Fable contributes `claude-fable-5`, `claude-fable-5-1` and `claude-fable-5-2`. Every one of these model IDs supports Agent Skills.